# Design note: Claude Code variables that apply in only some contexts

Several Claude Code environment variables are tied to a provider, a kind of session, or a place where they are set. All five below take the value `1`.

**Tied to a provider.** `CLAUDE_CODE_DISABLE_LEGACY_MODEL_REMAP` matters on the Anthropic API, where it prevents Opus 4 and Opus 4.1 from being remapped automatically to the current Opus version. No such remap runs on Microsoft Foundry, Amazon Bedrock or Google Cloud's Agent Platform.

**Tied to hosted sessions.** `CLAUDE_CODE_DISABLE_PERMISSION_PROMPT_NOTIFY_HOOKS` (v2.1.233 or later) applies where Claude Code passes permission requests to the Agent SDK's `canUseTool` callback, the arrangement that Claude Desktop and the VS Code extension use to host it. There it stops your `Notification` hooks for unanswered permission requests from running. Terminal sessions see no effect.

**Tied to the interactive terminal.** `CLAUDE_CODE_DISABLE_MCP_TASK_BACKGROUND` (v2.1.304 or later) has Claude wait for the result of a Model Context Protocol (MCP) task in an interactive terminal session. Automatic backgrounding, while on, still sends the call to the background after two minutes by default.

**Tied to self-hosted runners.** `CLAUDE_CODE_DISABLE_NESTED_SESSION_ID` (v2.1.317 or later) goes in the runner's environment. A `claude -p` run started inside a session then takes that session's ID and transcript in place of its own.

**Tied to the launching environment.** `CLAUDE_CODE_DISABLE_MOUNTED_DRIVE_RM_PROMPT` (v2.1.304 or later) turns off the mounted drive prompt that covers paths like `/Volumes/USB`. A copy in a settings `env` block is ignored, so it has to be in the environment that starts Claude Code:

```bash
export CLAUDE_CODE_DISABLE_MOUNTED_DRIVE_RM_PROMPT=1
claude
```